**We run an MCP server we haven't touched in ages. Will the TTL caching proposal break it?**

It won't. According to SEP-2549, the Model Context Protocol proposal created 2026-04-09 that added `ttlMs` (a freshness time in milliseconds) to results such as `tools/list` and `resources/read`, existing servers that don't provide the field continue to work unchanged. The proposal modifies or removes no existing fields or behaviors. A client that finds `ttlMs` missing SHOULD assume `0`, treat the result as immediately stale, and fall back on its own caching heuristics or notifications. If you update the server to follow the proposal, it MUST provide `ttlMs` on those results. Protocol changes after the SEP was finalized appear in the current specification and its changelog.